A film festival tracker shows editors an activity timeline: each phrase that was looked up online, the pages that came back, and a total at the bottom. The developer pairs phrases with pages by counting positions in an array.

Responses from the Claude Messages API's web search tool supply an explicit link. The `server_tool_use` block holds the query and an `id`, and the `web_search_tool_result` block that follows repeats that value as `tool_use_id`:

```json
[
  {
    "type": "server_tool_use",
    "id": "srvtoolu_01WYG3ziw53XMcoyKL4XcZmE",
    "name": "web_search",
    "input": {"query": "documentary festival submission deadlines"}
  },
  {
    "type": "web_search_tool_result",
    "tool_use_id": "srvtoolu_01WYG3ziw53XMcoyKL4XcZmE",
    "content": []
  }
]
```

Matching on those two fields joins each query to its results; the empty list here is a search with no matches. For the total, read `server_tool_use.web_search_requests` in the response's `usage` object.